A municipal planner has spent an afternoon polishing the funding rationale in a bike lane proposal with Claude. Her last three rounds of feedback swapped a word here and moved a comma there, and she wonders whether more tweaking is worth anything.

Anthropic's doc-coauthoring skill (`skills/doc-coauthoring/SKILL.md` in the anthropics/skills GitHub repository) has a rule for this moment. In Stage 2, Refinement & Structure, where the document is built one part at a time, its quality check sets a threshold: after 3 consecutive iterations with no substantial changes, Claude is told to ask the user whether anything can be removed without losing important information. The question turns attention from rewording to cutting. Once the planner is satisfied with that part of the proposal, the skill has Claude confirm it is complete and ask whether she is ready to move to the next one.